**Where the Managed Agents web tools run, and what networking does to them**

Claude Managed Agents ships a prebuilt toolset, `agent_toolset_20260401`, which includes two tools that reach the public web: `web_search` finds pages and `web_fetch` reads a URL. Both execute on Anthropic's servers, whether the session's environment is a cloud one or a self-hosted one. The environment's configuration still matters in one case.

That case is `limited` networking. A limited environment has an `allowed_hosts` list, and the list governs the web tools as well as the sandbox. When the agent calls `web_fetch` on a URL whose host the list does not match, it receives an error result. When it calls `web_search`, results from unmatched hosts are left out. An `allowed_hosts` list with no hosts in it shuts both tools down in practice: no page comes back from a fetch and no result comes back from a search.

The list is shared, which has a side effect. Adding a host so that the web tools can read it also opens that host to the session's sandbox.

The other environment configurations place no limit on the two tools. Under `unrestricted` networking, or in a self-hosted environment, the environment does not narrow what `web_search` and `web_fetch` can reach. The control that works in every environment is a domain filter on the tool itself: set `allowed_domains` or `blocked_domains` on that tool's entry in the toolset's `configs` array.